**Q: Bash permission options on `anthropic_beta_bedrock_agent`: what are they?**

There are three: `always_allow`, `always_ask` and `auto`. The `anthropic_beta_bedrock_agent` data source belongs to the Anthropic Terraform provider and reads a Managed Agents agent on Amazon Bedrock. The `bash` tool's `permission_policy`, the permission policy for tool execution, is a nested object rather than a String, and the three options are its read-only nested attributes:

```
tools.agent_toolset_20260401.configs.bash.permission_policy.always_allow
tools.agent_toolset_20260401.configs.bash.permission_policy.always_ask
tools.agent_toolset_20260401.configs.bash.permission_policy.auto
```

The provider's documentation lists no fields inside `always_allow`, `always_ask` or `auto`. Whether `bash` is turned on is reported separately, by the Boolean `enabled` that sits beside `permission_policy`.